**Descriptive fields of a returned `s3_mount` resource**

`BetaManagedAgentsS3MountResource`, the `s3_mount` entry in a session's `resources`, describes an S3 folder mounted into the sandbox of a Managed Agents session (beta) on Amazon Bedrock. Its `mount_path` tells where the folder is mounted in the sandbox, and `region` is the AWS Region of the bucket. The boolean `is_output` shows whether the agent writes finished work there. `description` says what the folder holds and `instructions` says how the agent should use it; each of those two is null if unset.